`~~project tracker` is the placeholder that Anthropic's Operations plugin, found in the knowledge-work-plugins repository, uses for the project tracking tool a user connects. Two MCP servers are included for it: Asana and Atlassian (Jira). Three further products appear in the plugin's connector table as other options for the category, namely Linear, monday.com and ClickUp.